# Decision guide: when a handbook change reduces a benefit

The last step of the handbook-updates skill, part of Anthropic's employment-legal plugin, is the promise check. It asks one question: does the proposed change reduce something that the old version of the handbook promised?

**If nothing promised is reduced,** the notice-or-consideration item on the skill's ready-to-publish checklist does not apply. The other items remain: cross-references updated, state supplements updated, version number and date updated, and the acknowledgment process if one is required.

**If a promised benefit is reduced,** the skill treats the change as a risk. Its reasoning is that some states regard handbook policies as contractual. Editing the document may therefore be insufficient. According to the skill, the reduction may call for advance notice or consideration, and in some cases it can't be done retroactively.

**What Claude is told to do about it.** The change is flagged, with a note on jurisdictional risk, and it is not blocked. The review goes on, and this conditional line on the checklist becomes relevant:

```markdown
- [ ] [If benefit reduction: notice/consideration addressed]
```

**Who decides and who follows through.** Approval of a handbook change rests with HR or legal leadership, and the skill does not give it. The skill likewise leaves out communicating the change to employees and tracking acknowledgments. The checklist lists the acknowledgment process as an item to consider before publishing, but recording who has acknowledged is not work that handbook-updates performs.